Budgeting an agent that looks up current information and then analyzes data in a sandbox takes more than a token estimate. On the Claude API, some tools that run on Anthropic's infrastructure, called server tools, carry usage-based charges that are added to what the tokens cost. The lookup step uses the web search tool and the analysis step uses the code execution tool. Each of the two has rates of its own, so both need to be checked separately from per-model token prices.